The monitoring chart for a PHP hairdressing-appointment assistant plots a rate-limit header from every Claude call. It has gaps, and they line up with the moments when calls failed, because the logging code only looks at the returned response.

Response headers in the Claude API PHP SDK come from two places, depending on the outcome. When the call succeeds, they are on the HTTP response that the `->raw` accessor returns:

```php
$response = $client->messages->raw->create([
    'model' => 'claude-opus-5-6',
    'maxTokens' => 1024,
    'messages' => [['role' => 'user', 'content' => 'Hello']],
]);
echo $response->getHeaderLine('anthropic-ratelimit-requests-remaining'), "\n";
```

When the call fails with an error, read the headers from the exception instead: inside the `catch` block, the response is at `$e->response`. A logger that covers both outcomes therefore needs one read from the `->raw` response and a second from `$e->response`.